Tomasz is building a multi-turn chess coaching bot with Claude on Amazon Bedrock. He wants to send the model's earlier working-out back in the next turn, and he has drafted a helper that trims and rewrites that text first to tidy it up.

He should drop the helper. The working-out comes from extended thinking, the feature that lets Claude reason before its final response, and it is protected against edits. In the assistant message, `reasoningText` holds two fields side by side: `text`, the thinking itself, and `signature`, a cryptographic signature.

When previous reasoning is included in a follow-up conversation, the signature verifies that the content has not been tampered with, so the thinking text cannot be modified. This prevents potential safety issues from altered reasoning. Tomasz should keep `text` and `signature` together, exactly as received, when he passes the reasoning back to Claude.